**The first `agent.thread_message_received` on a workflow run thread**

On each thread of a workflow run in Claude Managed Agents (beta), the first `agent.thread_message_received` event is the prompt that the workflow wrote. A workflow is a program authored by the primary thread's agent and run by the server. On this event, `from_session_thread_id` holds the primary thread's ID, and the API doesn't set `from_agent_name`. The API gives no guarantee about the prompt's text, so don't parse it.